**Can someone see admin settings without being able to change them?**

*On Claude Enterprise, is admin access all-or-nothing? I'd like a teammate to look at billing settings but not touch them.*

It's more granular than that. When you configure permissions for a custom role, each admin setting takes one of three levels: No access, Can view, or Can manage. You set these on the Permissions tab of the role editor.

For your teammate, set billing to Can view, which shows the same pages a manager of that area sees with the controls disabled or read-only. Analytics is an exception: it has no Can manage level, and its Can view isn't read-only. These admin permissions apply only to members whose role is set to "Custom."